**Refusals and `409`: two ways a settings write stores nothing**

A refused value and a `409` conflict error can each leave a Claude Tag API request (beta, Claude Enterprise only) with no settings saved, but with different certainty. After any refused value, none of that request's settings are stored, although a channel that the request set up remains set up. A `409` can be returned when another change is made while the request runs, and it usually, not always, means that no setting was stored.